RAG stands for Retrieval Augmented Generation, the technique Anthropic recommends for reducing long context latency in a Claude support chatbot. An embedding model, such as one from Voyage AI by MongoDB, converts information into vector representations. When a query arrives, the information relevant to that query is retrieved dynamically, so the prompt no longer has to carry all possible context every time. The result is a more scalable and responsive system.